# Change request: correct TUNNEL_DOMAIN and TUNNEL_ID on a Docker Compose MCP tunnel

**System:** Claude Enterprise MCP tunnel on Docker Compose. Host A is the first host, and hosts B and C were added from it. The team supplies its own server certificate, so the setup component does not run. The tunnel is not a research preview tunnel; one of those would need release 3.0.0 or later.

**Done already:** `TUNNEL_DOMAIN` and `TUNNEL_ID` are edited in A's `.env`, and A holds a connect token for the correct tunnel. Nothing is deployed.

**Plan, in required order**

1. *Certificate check.* Check the server certificate against the correct domain. In addition, run the following in the deployment directory on A, B and C, and compare the names that it prints with that domain:

   ```bash
   sudo openssl x509 -in data/tls.crt -noout -ext subjectAltName
   ```

2. *Renewal, conditional.* Should any check fail, renew the server certificate for the correct domain.
3. *Added hosts.* Fix `.env` on each added host that carries a wrong value. Because the ID is new, store a connect token on those hosts too. B and C both have the old values.
4. *Apply.* Apply the change on each host whose `.env` or token changed, which here means all three. Take them one at a time.

**Risk if step 3 is skipped:** An added host with a wrong domain or ID keeps accepting calls and fails them, even after A is correct.

**Reviewer's question:** Does the `openssl` command replace the certificate check? It does not. On Docker Compose it is an extra comparison, and it runs on every host.

**Verification:** Test the tunnel with a tool call.